**From what I can tell, the Unify plugin gives Claude read-only access to records. Is that accurate?**

It isn't. The tool list for the Unify plugin in the Claude marketplace includes four tools for object records, and two of them are named for creating or deleting:

- `create_object_record`
- `get_object_record`
- `find_unique_object_record`
- `delete_object_record`

The names of `get_object_record` and `find_unique_object_record` point to retrieval, while those of `create_object_record` and `delete_object_record` point to adding and removing a record. Unify is a plugin for finding, enriching and sequencing sales prospects, and these record tools sit alongside separate ones for objects themselves, such as `create_object` and `get_object`.